A name like `acme-claude-retention` is valid for a Google Cloud Storage bucket used for customer-owned storage in Enterprise Frontier Safeguards (beta), whereas `acme-google-retention`, `goog-retention` and `-retention` are not. The first contains `google`, the second starts with `goog`, and the third opens with a hyphen where a letter or digit must be, a rule that covers the final character too. Valid names run from 3 to 63 lowercase letters, digits and hyphens. Pick a new one, since Terraform creates the bucket, and pass it to the Admin API as `provider_config.bucket_name` at registration.